**No scripting, just eyeballing: how do I confirm a single request was tagged to the right customer?**

For a Claude API request, open the **Logs** page in the Claude Console at https://platform.claude.com/messages/logs and select the request. If it carried a user profile ID (the `uprof_` value that attributes traffic to an end customer), the ID is displayed under the label **User profile**.

Two limits apply. The page goes back 30 days, so older requests aren't there. It also lists only Messages API requests: batch, Claude Code, Claude Agent SDK and Claude Managed Agents requests are excluded, so you can't spot-check those this way.